Visitors to a natural history museum ask a phone guide about the exhibits, and each request resends the whole gallery catalog. School groups fire off questions seconds apart, while weekday afternoons bring long gaps. The developer wonders whether repeated content can be reused when Claude is reached through Google Cloud.

Prompt caching fits, and it is available on Claude Models on Google Cloud (Anthropic managed), the Claude API that Anthropic runs and that a Google Cloud project gives access to. Two durations are offered: 5 minutes, which is the default, and 1 hour, the one to consider for the slow afternoons. The developer can use automatic caching or place explicit cache breakpoints, and cache diagnostics is supported as well. None of these is marked beta on this offering. Model support is shown under Availability on each feature's page.